**Q: When did version 3.0.0 of the Claude Enterprise MCP tunnel come out? Given the number, I figured the reference Docker Compose file had earlier published releases that I should compare against.**

Release 3.0.0 of the MCP tunnel stack for Claude Enterprise came out on December 15, 2026. The reference Docker Compose file has no earlier published release to compare with, because 3.0.0 is its first. The same release is also the first published one of Helm chart 3.

The number 3.0.0 is the version of the Helm chart, which is named `tunnel`. Every tunnel stack release is listed under its chart version, including for people who deploy with Docker Compose. Chart 3.0.0 is also the minimum that Anthropic supports, along with the images of that release and later ones.